**Q: I'm pulling remote session transcripts through the Claude Compliance API and some entries have a `delivery` object. What shapes can it take?**

In the response of `GET /v1/compliance/apps/sessions/remote/{claude_remote_session_id}/messages`, `delivery` is either null or one of four objects, told apart by `type`:

- `poll_event`: an event delivered to the session, such as another person's Slack message
- `session_notice`: a notice from another remote session or from the server
- `queued_notification`: a notification placed in the session's notification queue
- `unknown`: a message delivered in a way this API version does not describe yet

The field is generally set on messages the session received outside its own turns and is null on other entries. More types may be added, so handle any `type` you do not recognize as `unknown`.